**Our Ruby job logs only "storage request failed." What should it log so we can diagnose refusals?**

Log the error's full text. When the API refuses a request for customer-owned storage in Enterprise Frontier Safeguards (in beta), the Anthropic Ruby SDK call fails with an error whose text holds the whole response body. Inside that body, look for `error.details.error_code`. A value of `organization_not_eligible` on a bucket registration, for instance, means customer-owned storage isn't available to your organization. The Python, TypeScript, C#, Go, Java and PHP SDKs work the same way. Rust is the exception: its error text doesn't hold the body, so you call `error_code()` on the API error.